`cache_control` can sit on a tool definition in the Claude API, as a sibling of the tool's `name`, `description` and `input_schema`. Set it to `{"type": "ephemeral"}` on the final entry of the `tools` array. That entry becomes a prompt caching breakpoint, and the cached prefix covers every definition from the first tool through the marked one.

```json
{
  "tools": [
    {
      "name": "lookup_order",
      "description": "Look up an order by its ID",
      "input_schema": {
        "type": "object",
        "properties": { "order_id": { "type": "string" } },
        "required": ["order_id"]
      }
    },
    {
      "name": "check_stock",
      "description": "Check stock for a product",
      "input_schema": {
        "type": "object",
        "properties": { "sku": { "type": "string" } },
        "required": ["sku"]
      },
      "cache_control": { "type": "ephemeral" }
    }
  ]
}
```